**Big picture, please: what are the moving parts when my Python app stores a file with Claude and then uses it in several prompts?**

There are two calls. First, `client.files.upload(file=...)` stores the file in the Files API and returns an object whose `id` identifies it. Second, `client.messages.create(...)` refers to that ID as `file_id` in a content block with source type `"file"`. You upload once and reuse the ID across as many API calls as you need.

```python
import anthropic
from pathlib import Path

client = anthropic.Anthropic()
uploaded = client.files.upload(file=Path("minutes.pdf"))

for q in ["Who attended?", "What was decided?"]:
    response = client.messages.create(
        model="claude-opus-5-6",
        max_tokens=16000,
        messages=[{"role": "user", "content": [
            {"type": "text", "text": q},
            {"type": "document",
             "source": {"type": "file", "file_id": uploaded.id}},
        ]}],
    )
```

This needs SDK 0.124.0 or later and no beta header. File content used in messages is billed as input tokens. Amazon Bedrock and Google Vertex AI don't offer the Files API.